Dmitri's game studio keeps shipping save-file bugs that slip past review. He has an idea for an instruction that would help the reviewer, but the repository has no rules file yet and he doesn't want to merge a guess.

Claude Code's `/eval-builder` command lets him try the rule first. It runs `/code-review` on a saved test set of past pull requests and scores which known bugs are caught. Dmitri adds his rule to `REVIEW.md` at the repository root, creating the file since it doesn't exist. He could also ask Claude to suggest a rule. Then he runs the eval again, with the same model and test set, before merging.

The command is in public beta and needs a Claude subscription and v2.1.346 or later. On native Windows, which Dmitri uses, code review evals also need Git Bash.